Reading or changing the configuration of an organization's Claude Code managed settings happens at `/v1/organizations/claude_code/managed_settings/configuration`, a path with no ID in it. A `GET` reads it, a `POST` changes it, and both give back `BetaClaudeCodeManagedSettingsConfiguration`. For Rust programs, the Anthropic Rust SDK wraps these beta requests as `retrieve(ConfigurationRetrieveParams)` and `update(ConfigurationUpdateParams)` on `client.beta().organization().claude_code().managed_settings().configuration()`.

```rust
// params: ConfigurationUpdateParams
client
    .beta()
    .organization()
    .claude_code()
    .managed_settings()
    .configuration()
    .update(params)
    .await
// returns BetaClaudeCodeManagedSettingsConfiguration
```